Did Claude Code actually register the hooks that a TypeScript Agent SDK app supplied? Hooks travel in the `hooks` part of the `initialize` request, which goes out at session start and once more for each call to `reinitialize()`. From Agent SDK v0.3.238 onward, the response to that request, typed `SDKControlInitializeResponse`, answers the question. A request without hooks gets a response with no such answer, because the field is omitted. The field to check is `hooks_applied`.

```typescript
function hooksIgnored(init: SDKControlInitializeResponse): boolean {
  return init.hooks_applied === false;
}
```